`files.store.s3.bucket` and `files.store.s3.region` configure the `s3` file store, one of the places where a self-hosted Claude Managed Agents server can keep Files API contents. The first (`CMA_FILES__STORE__S3__BUCKET`) holds the bucket's name and has no default. The second (`CMA_FILES__STORE__S3__REGION`) holds the bucket's AWS Region and defaults to the value of `AWS_REGION`, so it is required unless `AWS_REGION` is set. Both apply only when `files.store.backend` is `s3`, a value that needs `store.backend: postgres`.